**Two strictness settings for the template pattern**

The template pattern, in Agent Skills on Claude Platform, provides Claude with a template for output format, and the author matches its strictness to the need. The sentence that introduces the template sets the level. Strict requirements, such as API responses or data formats, get this line:

```markdown
ALWAYS use this exact template structure:
```

Cases where adaptation is useful get this one instead:

```markdown
Here is a sensible default format, but use your best judgment based on the analysis:
```